**Can Claude Code plan with Opus and then do the work with Sonnet?**

*I keep switching models by hand: Opus while I plan, Sonnet once it's time to carry the plan out. Is there something automatic?*

Yes, the `opusplan` alias in Claude Code does this. It is a special mode that runs on `opus` while you are in plan mode and changes to `sonnet` for execution.

```text
/model opusplan
```

Because the mode is built on the `opus` and `sonnet` aliases, the versions you get follow them. On the Anthropic API these are Opus 5.6 and Sonnet 5.6, which you should use with Claude Code v2.1.354 or later. In Claude apps gateway sessions the gateway sets both.